**I'm new to the Zoom Cobrowse SDK. How do I keep agents from seeing certain parts of a page?**

Use privacy masking, the Zoom Cobrowse SDK feature that hides sensitive information from agents. The features reference in the partner-built Zoom plugin for Claude shows two ways of applying it. One works in your markup, where you put a data attribute on each HTML element to be hidden:

```html
<div data-cobrowse-mask="true">Sensitive content</div>
```

The other works in JavaScript, where you give the `ZoomCobrowse` constructor a list of CSS selectors in its options:

```javascript
const cobrowse = new ZoomCobrowse({
  sdkKey: SDK_KEY,
  token: token,
  masking: {
    selectors: ['.sensitive-data']
  }
});
```

With the first approach each element is marked individually; with the second, the elements are identified by the selectors you list.